A status line is an example of per-request text, meaning content that differs on every Claude API call. With prompt caching on, it belongs at the end of the newest user turn, past the final cache breakpoint. On the requests that follow, the older turns must be resent unchanged, each still holding the status line it originally carried. Stripping or updating those old lines would alter bytes in the cached prefix and invalidate everything after the edit.